`toolTimeoutSec`, on a `managedMcpServers` entry in Claude Desktop on 3P, caps how many seconds Claude waits for one tool call to that MCP server. Two details govern how the time is counted. Progress messages from the server do not extend the limit. Time that a user spends on a sign-in or consent step during the call counts toward it. A server that asks for sign-in should therefore get a generous value, chosen as a whole number from 5 to 3600.